**Who runs the function when Claude uses a developer's tool**

The application runs it. When a developer offers Claude a function through the Claude API by passing its JSON schema in `tools`, Claude's part is to say which function to call and with which input parameters. The developer's code does the remaining work: reading those details, executing the function, and returning the result to Claude with the full conversation history so that Claude can give a final response. The details that the code reads come from the tool use block in Claude's assistant message.